Drug pipelines can be searched and explored from Claude by developer, therapeutic area, development phase, mechanism of action and 40+ parameters. A user could, for instance, look for drugs from a given developer or drugs that share a mechanism of action. This pipeline search comes from AdisInsight, the Springer Nature-powered connector listed in the Claude marketplace on claude.com.